**Mapping Claude Tag error wording to the thing you need to edit**

One object goes by different names in the error text of the Claude Tag API (beta, Claude Enterprise only). A Bundle's domain entries, which allow or block hosts, show up as "Bundle Domains" in domain errors such as `domain_limit_exceeded`. When `credential_host_restricted` reports that a rule of the organization blocks a host, it calls the domain entry a "network rule". In either case, the place to look is domain entries.